**Bringing personal setup along from the Claude Science app**

To keep a draft skill, an uploaded or GitHub-imported skill, a Specialist, or the memories about you, select it while adding standalone Claude Science app work to Claude, since these come only if chosen. Pro, Max and Ultra users can also select their allowed websites. A Specialist lands as a separate plugin with an on/off switch. Published skills need no moving because Claude already has them, and Claude Science includes the featured connectors. Two limits apply: a Team or Enterprise admin who blocks custom skills keeps Specialists and custom skills out, and HIPAA-enabled organizations can't move skills, Specialists or memories.